# Upgrade checklist: behaviors that depend on the Claude Desktop on 3P version

Administrators who move devices to a newer build of Claude Desktop on third-party (3P) should review three version thresholds. "Drawings" below are the charts, diagrams, and question forms that Claude shows in a conversation.

**19.28495.1: links in drawings.** Earlier versions ask the user about every link in a drawing, except in a project chat. In this version or later, a click in a drawing can open a web link with no question, and the address can carry conversation text to the destination site. The app keeps asking if there was no click, and for some links, such as an address of about 150 characters or more.

**20.3155.0: network access for drawings.** Before this version the drawing's frame has none. From it, a drawing can load code libraries, map data, and fonts from `cdnjs.cloudflare.com`, `cdn.jsdelivr.net`, `unpkg.com`, `esm.sh`, `fonts.googleapis.com`, and `fonts.gstatic.com`. As a general rule, each site needs a non-object entry in `allowedEgressHosts` that allows it, such as `"*"`, plus permission at the perimeter firewall.

**20.10192.0: model catalog.** An app configured from the Enterprise Admin Console starts fetching the catalog that labels the model picker, which it never did in earlier versions. The console can't turn the fetch off or use a mirror, although its settings about a model take priority over the catalog. Organizations without the console have both options.

**20.10192.0: ready-made cards.** Setting `mcpAppWidgetsEnabled` to `true` lets Claude also reply with cards, for instance a quiz, an itinerary, a comparison, or a product list. They stay off until the key is set. If your collector records Claude's responses, the cards are left out.